A candle maker sells online, takes card payments through a processor and keeps her accounts in bookkeeping software. With all three tools connected, a revenue total comes out far above anything she actually earned, and she wonders how.

The report-builder skill in Anthropic's Small Business plugin describes the cause in its gotchas file. A Shopify order settled through Stripe and recorded in QuickBooks exists in three systems, so summing across connected sources inflates revenue, sometimes by double. In the file's bad example, adding all three shows USD 129,000 when actual revenue was USD 43,000.

The fix is to pick one system as the revenue source and say which one in the report:

```
Revenue — USD 43,000 (source: QuickBooks; Shopify and Stripe used for
          fulfillment and fee detail only)
```